Finding out exactly which version of an agent a Managed Agents deployment used for a given run takes one lookup in the run's record. Deployments pin an agent and its version, so the record holds a small object such as `{"id": "agent_011CZkYqphY8vELVzwCUpqiQ", "type": "agent", "version": 1}`, where `version` is a number and `type` is `"agent"`. That object, captured at fire time, is the `agent` field of each deployment run listed by the Claude API's beta List Deployment Runs endpoint, `GET /v1/deployment_runs`.